"Request failed" is all that Aaliyah's Rust chatbot prints when Anthropic's API rejects a call. She maintains it for a veterinary clinic's front desk and has been adding temporary print lines to see what the server sent back.

A permanent fix appears in the Rust client of the Model Context Protocol (MCP) tutorial "Build an MCP client". After posting to the Messages API, `request_model` saves the HTTP status and reads the body as text. Any non-success status then becomes an error that contains both:

```rust
let status = response.status();
let body = response
    .text()
    .await
    .context("Unable to read the Anthropic response")?;
if !status.is_success() {
    bail!("Anthropic request failed with {status}: {body}");
}
```

The check happens before any JSON parsing, so a rejected call is reported with its status and response body. A body that cannot be read at all produces `Unable to read the Anthropic response` instead.